A Claude Console organization can share the single sign-on (SSO) configuration of a Team or Enterprise organization by joining its parent organization, where SSO settings are kept. Joining gives the Console organization the Identity and access page under Organization settings for configuring SSO and provisioning. The Console side has no way to start this process; the invitation has to come from the Team or Enterprise organization on claude.ai, the only place that offers the option called Merge Organizations.